# How to Set Routing Headers on MCP Events Requests over Streamable HTTP

These steps are for an MCP client that implements the Events extension proposal (SEP-3415, created 2026-10-05, status Final) on the Streamable HTTP transport. The SEP is a historical record of the accepted design, so check the current MCP specification for later changes.

1. **Set `Mcp-Method` on every request.** Its value is the JSON-RPC method name.
2. **Set `Mcp-Name` on the four methods that name an event.** For `events/poll`, `events/stream`, `events/subscribe` and `events/unsubscribe`, you MUST copy `params.name`, the event name, into this header. SEP-2243 defines `Mcp-Name`, and `tools/call` and `prompts/get` fill it from the same field. Load balancers and other intermediaries use it to route and rate-limit by event type without parsing the body.
3. **Leave `Mcp-Name` off `events/list`.** That method has no `params.name` to copy.
4. **Encode names that need it.** When an event name cannot be safely written as a plain ASCII header value, it MUST travel in the transport's Base64 sentinel format.
5. **Add argument headers.** An event type's `inputSchema` describes its subscription arguments, and a property there may carry the `x-mcp-header` annotation. Streamable HTTP clients MUST support it. For each annotated property with a value in `params.arguments`, the four methods from step 2 MUST carry an `Mcp-Param-{Name}` header, encoded as the transport describes. Every refresh of `events/subscribe` counts. Clients on other transports MAY ignore the annotation.

The server checks your work. If `Mcp-Name` is absent or differs from `params.name`, the request fails with HTTP `400 Bad Request` and `HeaderMismatch` (`-32020`).

These steps cover requests that the client sends. Webhook deliveries are not MCP requests and have no `Mcp-Param-*` headers.